A studio manager at an architecture firm notices that her designers have been adding small helper programs to Claude Desktop. One reads project folders and another drives a local tool. Nobody asked her first, and she wonders whether she has any say.

Those helpers are desktop extensions. They run on members' computers and can use files and tools there, and unless an administrator limits them, each member chooses which ones to install. On Claude Team and Enterprise plans, the organization has three broad options: give members the extensions it builds, limit members to a list, or turn extensions off. Her first task is deciding which extensions to allow. Each control has limits, so she should check what happens to extensions that members already have before she relies on a list.